**Narrowing what Claude Code can reach for**

Before a workshop, instructor Wei Lin wants a pared-down Claude Code: one particular helper agent should be unavailable, and Claude should have only a few built-in tools. Asking politely in the prompt feels unreliable to her.

Claude Code 2.1.0, dated January 7, 2026, added controls for both wishes. For agents, it added support for disabling a specific one with this syntax, where `AgentName` stands for the agent's name:

```text
Task(AgentName)
```

The syntax worked in two places: the permissions in `settings.json` and the `--disallowedTools` CLI flag. For tools, the release added `--tools` flag support in interactive mode, which restricts the built-in tools that Claude can use during interactive sessions.

Wei Lin disables the unwanted agent through her `settings.json` permissions or with `--disallowedTools` at launch, then starts the workshop session with `--tools` to limit the built-in tools.